While replaying recorded traffic, a developer at a shipbuilder notices an uploaded PowerPoint deck reported as having its tags read, but with an empty list attached. The screening code had waved it through, since nothing matched.

In Inference hooks file checks (beta), which Claude Enterprise organizations use to get an allow or deny verdict on uploads from their own AI security server, the answer `found` in `file.sensitivity_labels.type` makes no promise of completeness. The `labels` list can be incomplete, and it can be empty. A deck with no matching `label_id` may therefore still carry one of the shipbuilder's Microsoft Purview sensitivity labels.

The empty case deserves its own branch: when `labels` is empty, apply the organization's policy for unlabeled files. More generally, the server shouldn't allow a file only because no label was found.